**Checking whether a profile ID works in your region**

To find out which regions accept a particular inference profile ID for a Claude model on Amazon Bedrock, you need a listing that pairs each ID with its regions. Prefix support also changes: AWS adds prefixes (the `global`, `us`, `eu`, `jp` or `au` at the start of an ID) over a model's life, so Anthropic's own prefix table may not match what AWS shows. The listing of IDs and regions is on AWS's Anthropic model cards.